An event planner app lets Claude search the web for concerts and also call the app's own calendar function on the phone. Its inline search labels usually show results, yet in turns where the calendar was consulted too, a label sometimes stays empty.

This follows from how Claude for Foundation Models, the beta Swift package for Apple's Foundation Models framework on the OS 27 betas, reports server tools such as web search. When a turn also includes a call to a client-side tool (one that the framework runs on the device), the server tool's result can land in a later response. The app's labels come from `entry.claudeServerToolActivity(for: segment)` on a `Transcript.Response` entry, and in that case the method returns the call with no `outcome`.

Only `session.transcript.claudeServerToolActivities`, the conversation-wide list of `ClaudeServerToolActivity` values, matches the call to its result. The app should read results from that list.